The first word of each result line tells an administrator which content a Claude Desktop on third-party (3P) device is exporting. After a test prompt containing `laptop1-capture-check`, the stored OpenTelemetry logs are searched like this:

```bash
grep -rohE '(prompt|tool_input)"[^}]*laptop1-capture-check' \
  /var/log/claude-otlp | sort -u
```

A line beginning with `tool_input` shows that the `toolDetails` category is on, and one beginning with `prompt` shows the same for the `userPrompts` category. Both are categories of the `otlpContentCapture` key.